**Auto mode classifier miss rate in Apollo Research's testing**

Claude Code's auto mode classifier, which reviews tool calls in place of permission prompts, saw its miss rate fall from 12% to 7% after Anthropic hardened it. The figure spans both of Apollo Research's attack sets: the one shared with Anthropic and the one held out from it. Anthropic attaches a caution. The attacks are synthetic, adversarial by design, and more malicious than anything Claude would do unprompted, so 7% should not be taken as the miss rate on real traffic.